**How do I know when something is worth adding to my CLAUDE.md? I never think of what to write until it's too late.**

Think of CLAUDE.md, the instruction file that Claude Code reads at the start of every session, as the home for anything you would otherwise re-explain. Four moments signal that it's time to add an entry:

- Claude repeats a mistake it has already made once.
- A code review turns up something Claude should have known about this codebase.
- You find yourself typing the same correction or clarification into chat as in the last session.
- A new teammate would need that same context to be productive.

For example, if you have told Claude in two sessions running which command runs the tests, write that command into the file.